Amazon Bedrock and Claude Models on Google Cloud (Google managed) both have beta support for offering Enterprise Frontier Safeguards (EFS) to customers, yet some companies can't currently use EFS on either one. Before planning to put customers' safety data in a bucket you or they hold on these two platforms, check your company's agreements with Anthropic. The one that rules EFS out there is a Business Associate Agreement (BAA).